Falling a generation or two behind within a tier can leave savings unclaimed on the Claude API. Published Anthropic runs often found the cheapest upgrade in the newer model with effort turned down. Counterexamples exist too. Against Claude Fable 5.1, Claude Fable 5.2 was cheaper per task yet lower-scoring on one research benchmark, and at its default effort it was more expensive per solved task on a coding benchmark. A measurement on the application's own workload settles the question, and this upgrade check precedes any step-down to a cheaper tier.